# Cowork, Chat, and Code tab sessions and the gateway policy

Cowork and Chat sessions in Claude Desktop do not fetch the Claude apps gateway policy, which means the gateway's block is not the selected managed settings source for them. A Code tab session does fetch it when two things are true: the policy's settings are under `code`, and the conditions for the Code tab hold. In that case the gateway's `code` settings become the selected source for that session.